A product manager at a logistics startup has been holding off on a feature in which an agent operates an old desktop shipping program by clicking and typing. Her team prefers not to build on anything still labeled beta, so she wants to know whether the capability has left that stage.

It has. Anthropic announced in its claude.com changelog, under the title "Computer use tool is now generally available," that the computer use tool is out of beta. The release came with a new toolset version, and its identifier is `computer_toolset_20260801`. The changelog entry is tagged for API accounts and the Engineering department. When she writes the plan for her developers, the version to name is `computer_toolset_20260801`, since that is the toolset under which the computer use tool became generally available.